The Operations plugin in Anthropic's repository anthropics/knowledge-work-plugins includes six skills. A skill here is domain knowledge that Claude uses automatically when it is relevant, in contrast to the plugin's slash commands, which the user invokes explicitly. The six skills are named `vendor-management`, `process-optimization`, `change-management`, `risk-assessment`, `compliance-tracking` and `resource-planning`.